# Worked example: a tutoring chat with Claude crosses its compaction threshold

A learner asks Claude three questions about Python decorators: how they work, what a timing decorator looks like, and how to write one that takes arguments. This is the demo conversation from the Claude Cookbook's November 2025 manual compaction example, which uses the Anthropic Python SDK (0.74.1 or later) and no tools. Learning conversations that run for dozens of exchanges suit manual compaction, as do brainstorming and repeated feedback on a draft.

The demo sets `COMPACTION_THRESHOLD = 3000`, a deliberately small figure; a real application would use a larger one.

Suppose, for illustration, that one turn's `response.usage` contains these values:

| Field | Tokens |
|---|---|
| `input_tokens` | 1,200 |
| `cache_creation_input_tokens` | 0 |
| `cache_read_input_tokens` | 1,000 |
| `output_tokens` | 900 |

Input counts as 1,200 + 0 + 1,000 = 2,200, because cache tokens are included. Adding output gives `total_tokens` of 3,100, which exceeds 3,000. The loop therefore requests a summary, with `client` as the Anthropic client and `MODEL` as the model name:

```python
summary_response = client.messages.create(
    model=MODEL,
    max_tokens=4096,
    messages=messages + [{"role": "user", "content": SUMMARY_PROMPT}],
)
summary_text = "".join(
    block.text for block in summary_response.content if block.type == "text"
)
messages = [{"role": "user", "content": summary_text}]
```

`SUMMARY_PROMPT` is the instruction sent with the history. It requests a continuation summary inside `<summary></summary>` tags under the headings Task Overview, Current State, Important Discoveries, Next Steps and Context to Preserve. It also says to be concise but complete, to favor details that prevent duplicated work or repeated mistakes, and to write so that work can resume immediately.

The history is now a single message, and the learner's next question is appended after it.